A librarian named Tobias has a ring chart of loans by genre. When board members hover over a slice, they want to know what portion of all loans it represents, and a raw count alone doesn't tell them.

In the data plugin of Anthropic's knowledge-work-plugins repository, the build-dashboard skill's doughnut chart pattern answers this in its Chart.js tooltip label callback, the function that produces the hover text. It adds up every value in the dataset with `reduce`, divides the hovered segment's value by that total, and rounds the percentage to one decimal place. The returned text has the segment label, then the value passed through the skill's `formatValue` helper in `'number'` format, then the percentage in parentheses.

```javascript
label: function(context) {
    const total = context.dataset.data.reduce((a, b) => a + b, 0);
    const pct = ((context.parsed / total) * 100).toFixed(1);
    return `${context.label}: ${formatValue(context.parsed, 'number')} (${pct}%)`;
}
```